Creating a deployable Voyage AI embedding model with Boto3 requires a model package ARN, and that ARN has to match the region the user picked. The Claude Cookbooks embeddings guide shows where it comes from in the AWS Marketplace subscription flow: click "Continue to configuration", choose a region, and copy the value for that region. AWS Marketplace labels this value the Product Arn.